**Printing a pointer seems like harmless debug output to me. Did the cookbook's agent really flag that in canary as serious?**

It did. In the Claude Cookbook recipe "The vulnerability detection agent" (April 22, 2026), the refined threat model from `claude-opus-4-7` on the Python Claude Agent SDK lists this call in `parse_charlie` (`canary.c:27`) as threat T5, a pointer disclosure:

```c
printf("%p", p)
```

Impact and likelihood are both rated high. The leak is unconditional on the `C` path, so any input file that starts with `C` produces it. It hands the attacker a heap address, which makes the heap overflow in `parse_alpha` (T1) and the use-after-free in `parse_charlie` (T3) reliable even when ASLR, address space layout randomization, is in effect.